Anthropic's aia-generation skill, the AI impact assessment skill of the ai-governance-legal plugin in the claude-for-legal repository, closes with a next-steps decision tree built per the `## Outputs` section of the plugin's CLAUDE.md. There are five default branches: draft the X, escalate, get more facts, watch and wait, and something else. The skill describes them as "a starting point, not a lock-in," to be customized to what it just produced. In its words, "The tree is the output; the lawyer picks."